A worker process at a sheet-music store writes composer biographies with Claude Fable 5.2 and `speed: "fast"`. To avoid `429` errors, it sleeps for a fixed 30 seconds after every ten requests, whether or not capacity is running low.

Fast mode, Claude Platform's premium-priced option for faster output, has a dedicated rate limit and reports its status in response headers that can replace the fixed sleep:

| Header | What it reports |
| --- | --- |
| `anthropic-fast-input-tokens-remaining` | Remaining fast mode input tokens |
| `anthropic-fast-output-tokens-remaining` | Remaining fast mode output tokens |
| `anthropic-fast-input-tokens-reset` | Time when the fast mode input token limit resets |
| `anthropic-fast-output-tokens-reset` | Time when the fast mode output token limit resets |

The worker can continue while both remaining counts cover the next biography, and pause until the matching reset time when one runs short. It still needs to handle `429` errors, since fast mode's ramp limits can trigger them after a sharp increase in usage.